A signature and a docstring already describe what a Python function accepts and what it does. The Anthropic Python SDK turns those two things into a tool schema, so a tool for function calling (tool use) can be defined and run as a pure Python function. The helper that performs the conversion is the `@beta_tool` decorator, placed directly above the function definition.

```python
from anthropic import Anthropic, beta_tool

client = Anthropic()


@beta_tool
def count_words(text: str) -> str:
    """Count the words in a piece of text.

    Args:
        text: The text whose words should be counted
    Returns:
        The number of words, as a string.
    """
    return str(len(text.split()))
```